**What to decide before coding tools for a Claude connector**

A developer eager to start on tool code for an MCP (Model Context Protocol) server should hold off until one question is answered: how will the server admit Claude and its users? Reading the generic MCP specification alone doesn't fully answer it, since the OAuth client in Claude departs from that specification in a few places. The decision to make ahead of the tools is the server's authentication method.